**Briefing: the Mintlify connector in the Claude marketplace**

Mintlify has a connector listed in the Claude marketplace. The connector links Mintlify to Claude, and its listing sums it up in one tagline: "Search, read, and edit your documentation". The stated purpose is to let users keep their documentation accurate and up to date without leaving their conversations with Claude.

*What Claude can do once connected.* The listing names three kinds of work. Claude can search across every page of the documentation. It can read content and edit it directly. It can also ship changes, so the work extends past finding and editing a page.

*What the listing says it suits.* Three situations are given as good fits for the connector:

1. A product has changed, and the outdated pages need to be fixed.
2. A product is growing, and sections of the documentation need to be reorganized.
3. New content needs to be drafted alongside the code that it documents.

These three use cases are the listing's own description of the connector.

*How the parts fit together.* The first situation shows how the abilities combine. After a product change, a user could ask Claude to search every page for mentions of the old behavior, read the pages that come up, edit the outdated passages, and ship the changes, all from within the conversation.